`knownFailure` is an optional field in the `project.json` of an Anthropic TypeScript SDK ecosystem test project. It states why the project currently fails because of an SDK bug. With the field set, a failing step reports `XFAIL` instead of failing the run, although a failing install still fails it. Once the step passes, the report is `XPASS`, which fails the run so that the field gets removed. The failing step belongs last in `steps`, so the other steps still run.